**Four mistaken beliefs about prompts and cost in Claude apps**

These beliefs come up when a team uses an eval to make a Claude-powered app cheaper at equal or better quality. Effort is the setting searched alongside the model, and a cell is one model at one effort level.

**"A prompt that gained points on one model will gain them on the next."** Measured improvements of +30 and +15 points on two model families were each specific to their own model. For one newer model, no prompt change could address the failure mode.

**"Instructions that force extra work are where the money goes."** One dated opener required plan files, re-reading after each edit and the whole test suite after each change, and an audit rated its removal an obvious saving. The cleaned version saved nothing, since per-run cost was bound by turn count and context growth. Ignored text is only part of the explanation. The model disregarded a forced-reasoning ritual entirely, but it followed a plan-file instruction in 17 of 20 runs, and deleting that saved nothing either.

**"A new prompt means redoing the model × effort search."** The follow-up is a single cheaper cell. When it passes at a cost below the incumbent's (the configuration currently leading), it becomes the configuration sent to the final confirmation run. When it doesn't, the incumbent stays.

**"A winning prompt is safe at any effort level."** The winner was picked at one effort point, and how prompt and effort interact directly has not been measured. A prompt tuned under rich thinking may fail to hold at lower effort. A final joint confirm, which tests model, prompt and effort together, insures against that outcome.